A quality assurance tester finds bugs all day and files them in Linear. He wonders whether, from a conversation with Claude, he could file a new one, change an old one, see what is on his own list, and check how the team marks and tags its work.

The Linear connector for Claude has tools for each of these. Five concern issues themselves: `get_issue`, `list_issues`, `create_issue`, `update_issue` and `list_my_issues`. Filing a bug matches `create_issue`, changing one matches `update_issue`, and his own list matches `list_my_issues`.

Three more tools cover issue statuses and labels: `list_issue_statuses`, `get_issue_status` and `list_issue_labels`. The connector's Claude marketplace listing says that issues are managed with natural language, so the tester writes his request in plain sentences.